The "Stop using your bucket" steps have to be followed in order, on Amazon S3 and on Google Cloud Storage, to take away Anthropic's access to customer-owned storage in Enterprise Frontier Safeguards (EFS, in beta). Customers are free to remove that access, but there is a service risk. For Sealed Safety Data (prompts, responses, and model reasoning encrypted in Anthropic's format), the affected workspace may have its requests refused until access is restored.